**Does the way we pay Anthropic affect how a Sign in with Claude app goes live? Finance told me Anthropic sends us invoices.**

It does. When Anthropic invoices your organization, known as invoiced billing, your Sign in with Claude app is live the moment you publish it. Later changes to the app need no review either.

That differs from the standard path, where a published OAuth app shows **In review** unless Anthropic approves it at once, and where a new name, logo, or homepage sends a live app back to review. Because publishing takes effect immediately in your case, finish testing with your test users before you publish. Keep in mind that Sign in with Claude is in beta and might not be suitable for production use.